Halfway through a nightly provisioning job, a platform engineer's network connection dropped, and she cannot tell which Slack channels were already prepared for Claude. She has started writing a spreadsheet to track them. That is unnecessary with the beta Claude API endpoint Set Up Slack Channel for Claude Tag (`POST /v1/organizations/claude_tag/slack_channels`), because the request is safe to repeat. When a channel is already set up, the endpoint returns the existing channel. It does so whichever way the setup happened: in claude.ai, through Claude's first use in that channel, or by an earlier API request. She can rerun the whole job from the top, and channels that a colleague set up by hand in claude.ai come back with their existing `slch_` identifiers.